# The geometry estimate in claude-for-manufacturing

The claude-for-manufacturing plugin, kept in the anthropics/claude-plugins-official repository, defines handoff contracts: files that fix the shape one skill emits and another skill consumes. The geometry estimate is one of them, at contract version 1. It belongs to Chain 1, RFQ to quote (steps 7 to 9). The `rfq-to-quote` skill emits it at its design step, step 7, and the `quote-build` skill consumes it at the hours step. An estimator may also type one by hand.

An estimate describes the part as the plant would make it, read from the customer's drawing. It holds the stock, the datums, every feature together with the tolerance that drives it, the setups and the operation list. How `quote-build` uses it depends on whether a routing exists for that part and revision. With no routing, `quote-build` derives hours from the estimate. With one, the estimate is what the routing is cross-checked against.

Two design rules shape the contract. The first is that the estimate stays inside the plant. The model it describes was generated by the plant to estimate from; it is neither the customer's design nor a proposal, and nothing in it is sent. The rule extends to `cost_down_proposals`, since a cheaper way to make the part is an idea for the estimator and not a change offered to the customer.

The second rule is that the contract must be hand-authorable. Where Fusion, the CAD backend, is not connected, an estimator can type the feature list from the drawing into the same shape, and the hours step treats it exactly as it treats a generated one. Every model-only field may therefore be null, and the required core is limited to what a person reading a print can fill in.